`input_json_delta` events fill in a web search call that a Claude Messages API stream opens with `"input":{}` on its `server_tool_use` block. Each event has a `partial_json` string, which is not complete JSON alone, so the strings are joined before parsing. This Python code uses the fragments from Anthropic's Claude Opus 5.6 example:

```python
import json

fragments = ["", "{\"query", "\":", " \"weather", " NY", "C to", "day\"}"]
query = json.loads("".join(fragments))
print(query)  # {'query': 'weather NYC today'}
```